Why would this Python SDK call fail with `404` for a claude.ai project that hasn't been deleted and belongs to your own organization?

```python
import anthropic

client = anthropic.Anthropic()

project_tags = client.beta.organization.apps.projects.tags.retrieve(
    "claude_proj_01KGp4eZNug9ri4kE35RSppq"
)
```

One possible cause is that the project is protected with trusted devices. An attempt to write its project tags, the labels such as `cost_code` that group spend in reports, meets the same error. Protected projects are one exception to what the Admin API project tag endpoints cover, in the beta for eligible Claude Enterprise organizations.